To estimate spending, the developer of an escape-room puzzle generator logs a cost for every Claude API call that completes. In some calls Claude declined and wrote nothing, and the log still adds a charge for them. The estimate comes out higher than the bill.

A billing change of June 2, 2026 accounts for the gap. From that date, a Claude API request was no longer billed when it returned `stop_reason: "refusal"` without Claude having generated any output. The `stop_reason` field says why a response ended, and `"refusal"` marks a declined request.

The logger should record zero cost only when both conditions hold: the stop reason is `"refusal"` and no output was produced. A refusal that came after Claude had already written part of a puzzle fell outside this change.